**We just acquired a company with its own Claude account. Can their saved Claude Sonnet 5.5 chats continue under ours with the reasoning intact?**

Only if the two accounts are linked. A Claude Sonnet 5.5 `thinking` block, the stored reasoning that a client replays with the conversation history, stays with the account that produced it or an account linked to that one. When any other account sends it, the block is removed before the model sees it. The request still succeeds, so the conversation continues without that earlier reasoning and no error tells you so.

The restriction doesn't cover thinking blocks from earlier models. If some of those saved chats were produced by Claude Sonnet 5, for example, their blocks aren't dropped for coming from another account.